**A delivery for an unknown MCP subscription `id`**

A gateway may receive a POST for a subscription it does not know yet, for instance because the `events/subscribe` response has not propagated to it. It already knows the secret, which came from the client, but it cannot route the message. The recommended move is a retryable status, after which the MCP server's backoff brings the message again. The MCP Events Extension (SEP-3415, created 2026-10-05) names `503` and `425 Too Early` for this, covering events and the `gap` and `terminated` control envelopes. The `verification` challenge falls outside this guidance, since on first subscribe the receiver never has the `id` yet.